# The five decisions of a Claude Enterprise rollout

Every company that deploys Claude Enterprise answers the same five questions: Structure & Identity, Access, Governance, Spend, and Visibility. The sequence matters. Each decision scopes the ones after it, so they should be made in that order.

**Structure & Identity** comes first. It settles how many organizations the company runs and which groups live inside them. Every other control scopes to the groups defined here, which is why nothing precedes it.

**Access** follows. It settles which surfaces and which connectors each group gets, where a surface is a place in which members use Claude. Because that reach is assigned to groups, the groups have to exist already.

**Governance** is third. It asks who can build and share customizations, and how freely they can do so. The answer depends on what access already reaches, so it waits until Access is decided.

**Spend** is fourth. It settles where caps sit and who owns the escalation. Caps attach to groups, and they get tuned once usage appears.

**Visibility** closes the sequence. It covers what the company can measure and how long data is kept, and it is how the company measures the outcomes of the other four decisions.

Read as a chain, the dependencies are easy to recall. Groups are defined first, surfaces and connectors are granted to those groups, customization rules respond to that reach, caps attach to the same groups, and measurement reports on the result.